**Qualified Health's internal model benchmarking**

Qualified Health continuously evaluates multiple large language models through an internal benchmarking process. The process combines automated testing with structured review by practicing physicians. According to Anthropic's case study, models are assessed on three abilities: accurately extracting structured clinical information from complex source data, minimizing failure modes such as hallucinations, and providing traceable citations back to the underlying records.